**Does `terraform destroy` archive Managed Agents environments, vaults, skills and memory, or really delete them?**

With the Anthropic Terraform provider, these Claude Managed Agents resources get deleted, not archived:

- `anthropic_beta_environment`: the environment is deleted.
- `anthropic_beta_vault`: the vault is deleted.
- `anthropic_beta_vault_credential`: the credential is deleted.
- `anthropic_beta_memory`: the memory document is deleted.
- `anthropic_skill`: the skill goes, and every version of it goes too.
- `anthropic_beta_memory_store`: the store is deleted, except when it is archived.

Agents and deployments differ, since destroying those archives them permanently. Types with `beta_` in the name call beta APIs. Where a resource has deletion protection, which defaults to on, the destroy fails with an error while protection stays enabled.